The cookbook-audit style guide in anthropics/claude-cookbooks gives a notebook's conclusion two jobs: mapping back to the learning objectives, and directing readers to other readings, links or ideas to pursue. Its good example recaps a guide on building MCP tools, lists the topics covered, and suggests next steps for real projects, such as considering performance at scale. Its bad example is a single "We've demonstrated how…" line, which the guide faults for putting less emphasis on applying the lessons to the reader's specific context.